A base-rate cut that exceeds the per-change limit should not be staged; the merchant should instead be offered the lowest base rate the limit permits, or the requested price as a date-bound promotion on the soft weeks. Reaching that conclusion starts with reading the pricing context. This is the standard for a good portal answer set by the README of ACME Travel in Anthropic's anthropics/commerce-agents repository, illustrated by a request for $89 on the Baixa guesthouse, a 29% move.